# Learner needs and the eight rules in the k12-lesson-differentiation skill

A differentiated lesson from Anthropic's `k12-lesson-differentiation` skill, published in the anthropics/k12-teacher-skills repository on GitHub, has three tiers: below, at and above grade level. Two inputs shape those tiers. One is what the teacher has said about particular students, and the other is a fixed set of eight rules.

The first input comes from the learner needs check. Before generating anything, Claude is told to scan the conversation silently for English language learner (ELL) levels, WIDA levels, IEP (individualized education program) goal areas, 504 accommodations or specific student needs. Whatever turns up goes into the tier design, the Below tier above all. The check runs every time, including when the teacher has already specified scope. Unless the teacher names a language, the wording to use is "home language".

The second input is Step 3, which applies every rule from the subject's reference file to every lesson:

- R1: output structure
- R2: standard scope preservation
- R3: tier entry points
- R4: below-level scaffolds with a density cap
- R5: required pedagogical infrastructure
- R6: invisible modifications
- R7: within-level progressive scaffolding
- R8: scope/defaults

All subjects share this structure, but scaffold types, tier entry points and extension quality tests vary by subject.

The two inputs meet at R8, which includes a question asked before generation. If that question has not fired because scope was already given, and no needs were mentioned, Claude adds a notice about its UDL (Universal Design for Learning) defaults to the first response: "No specific learner needs were provided — I've applied UDL defaults (sentence supports and vocabulary across all tiers). Share any ELL levels, IEP goals, or specific student data and I'll adjust."